**Postmortem (illustrative): the overnight Claude API eval that never finished**

*Summary.* A team started an eval of its Claude API application in the evening. By morning the batch had been torn down, and several worker slots had done no useful work for hours.

*First failure: stuck workers.* The runner streamed responses and killed a case only after a period of silence. Some connections hung but went on emitting keepalives, so the inactivity timer never fired. A hung stream can do this indefinitely, and each one held its worker slot.

*Second failure: instant retries.* When the API returned a transient 429, the runner resent the request immediately. That zero-delay loop multiplied cost with nothing visible in the results, and a single 429 grew into a dead batch. One engineer proposed removing retries altogether. That would have turned 429 and 529 errors into spurious failures, which can make one variant or one time of day look worse than it is.

*Why nobody noticed.* Result rows held a score and a latency but no record of retries. Only the bill showed how many attempts had run.

*Action items.*

1. Enforce a hard wall-clock ceiling on each case's total time, regardless of whether the stream appears alive.
2. When the ceiling fires, write the attempt to `errors.jsonl`, the sidecar file for attempts with no scorable output, as a timeout. Never score it as a zero.
3. Retry 429 and 529 errors with jittered backoff (a randomized delay) and a cap on attempts.
4. Store the attempt count on every row, so that retries can be left out of latency and attempts run can be compared with attempts scored in the data itself.